# Brand Voice guidelines now and later: a comparison

In Tribe AI's Brand Voice plugin for Claude Cowork, the guideline-generation skill creates brand voice guidelines, and the `/brand-voice:enforce-voice` command puts them to work when content is created. How the command gets hold of the guidelines differs between the conversation that produced them and later sessions.

| | Same conversation | Future sessions |
|---|---|---|
| Where the guidelines are | Already present in the conversation | In the saved guidelines file |
| How `/brand-voice:enforce-voice` reaches them | It uses them immediately, without loading from file | It finds the saved guidelines automatically |
| When no working folder is set | The guidelines remain available | No file was saved |

The last row follows from an explicit instruction. Without a working folder, the skill has Claude skip the save and tell the user that the guidelines will only be available in this conversation.

When the save does go ahead, the skill asks Claude to confirm it by stating the full absolute path of the file and to mention that `/brand-voice:enforce-voice` will locate the guidelines automatically in future sessions.

After saving, Claude is told to offer three ways to continue:

1. A walk through the guidelines section by section.
2. A start on creating content with `/brand-voice:enforce-voice`.
3. Resolution of open questions, which are the ambiguities that the skill raised during generation, each paired with an agent recommendation.